Explicit confirmation is required before Claude runs any destructive or billing-sensitive action in a WorkOS workspace. That safeguard sits on top of a set of administrative actions Claude can take there, which include configuring connections, managing users and their memberships, and creating or updating organizations, among other operations. Both the actions and the confirmation step belong to the official WorkOS connector in the Claude marketplace.